Because the rmcp crate does not validate tool results, the Rust Model Context Protocol (MCP) tutorial client prepares its own checks at connection time. It wraps each tool's declared schema in a `serde_json` `Value::Object` and passes it to `Validator::new` from the `jsonschema` crate. A tool with no `output_schema` gets no validator. The compiled validators end up keyed by tool name in the `output_schemas` map of `MCPClient`.

```rust
let schema = Value::Object(schema.as_ref().clone());
let validator = Validator::new(&schema).with_context(|| {
    format!("Failed to compile output schema of tool {}", tool.name)
})?;
self.output_schemas.insert(tool.name.to_string(), validator);
```